**Pinning the proxy's image and giving it dedicated nodes**

To run the self-hosted Agent Proxy for Claude Code (public beta) on nodes that host nothing else, the pod needs the label and taint of a node pool reserved for it, filled into `<pool-label>`, `<pool-name>` and `<pool-taint-key>`. To fix exactly which image runs, the container names it by digest rather than by tag:

```yaml
image: <your-registry>/agent-proxy@sha256:<digest>
```

The digest comes from the last line of the `docker push` output. Both settings go in the example Deployment manifest, saved as `agent-proxy-deployment.yaml`.